**Doesn't Anthropic work out the right federation rule from my JWT? I planned to send only the token when using Workload Identity Federation with the Claude API.**

There is no implicit rule search, so the JWT alone is not enough. Each token-exchange request, in which your identity provider's JWT is traded for an Anthropic access token, carries the federation rule ID (`fdrl_...`), the service account ID (`svac_...`) and your organization ID. If the rule covers more than one workspace, the request needs your workspace ID as well, and the exchange fails without it. The **Connect workload** wizard in the Claude Console creates the rule and the service account, so note both IDs when you run it.